**Troubleshooting: an effort comparison in Claude Code gives unexpected token counts**

*Symptom.* You ran the same short prompt, a request for a script that converts CSV to JSON, in three Claude Code sessions on one model at low, default and max effort. Effort is the signal of how hard the model should work. The token counts should rise from low through default to max, with a working converter from every run, but your numbers do not follow that order.

*Check 1: did the default run inherit a level?* The levels from low through xhigh carry over into the next session once you set them with `/effort`. Launching plain `claude` therefore does not guarantee the default. Start that run as follows, and reset the level before pasting the prompt:

```bash
cd .. && mkdir effort-default && cd effort-default && claude
# then run /effort auto
```

`/effort auto` returns the session to the model's default level. For the low and max runs, pass the `--effort` flag at launch so that each begins at its own level.

*Check 2: did you read the right number?* `/usage` shows what the current session consumed. The figure to record is the session's token total. Everything else on that screen varies by plan, so a coworker on another plan may see a different layout. Because the command covers only the session you are in, check it at the end of each run, before exiting.

*Check 3: is the level capped?* An admin on an Enterprise plan can limit the maximum effort per model. A request above the limit runs at the cap, and Claude Code says so.